Three common questions about a Claude Console organization each map to an API. How many tokens were used and what they cost is answered by the Usage and Cost Analytics API. How productive Claude Code use has been is covered by the Claude Code Analytics API. What rate limits apply to the organization comes from the Rate Limits API, which also lets a program set workspace limits. A program can call every one of them with a Console Admin API key.